**Q: My understanding is that the `compartment_id` from Anthropic's `anthropic_workspace` Terraform data source has to go into my key configuration whichever cloud holds the key. Is that so?**

No, the requirement depends on the cloud. `compartment_id` identifies the Workspace's encryption compartment. When you configure a customer-managed encryption key (CMEK) in AWS KMS and that key isn't bound to a user profile, you reference the value in your KMS key-policy condition, which scopes the key to this compartment. On GCP and Azure, Anthropic enforces the compartment binding automatically, so you do not need to reference `compartment_id` in your key configuration on those clouds. The CMEK integration guide describes the required key configuration.